The welcome material that Amara's training company shares with clients has gone stale. One paragraph names a former colleague, two items are obsolete, and a new brochure should go in. She wants to know if these edits can be made while chatting with Claude.

Her company keeps this material in Valuecase, and the Valuecase App on the Claude marketplace links Claude to a Valuecase workspace. Its content-editing tools include `add_or_edit_content_items`, `edit_content_item`, `delete_content_items`, `insert_asset_library_item`, and `get_content_editing_guide`. The names line up with her chores. Correcting the single paragraph fits `edit_content_item`, removing the obsolete entries fits `delete_content_items`, and placing something from the asset library fits `insert_asset_library_item`. For adding or changing several items there is `add_or_edit_content_items`, while `get_content_editing_guide` is named for fetching a guide to content editing.